**FAQ: Resumable Messages and where Claude streaming runs**

*Is Resumable Messages generally available?*
No, it is a beta feature of the Claude Messages API, and its recovery steps matter only for requests that enable it.

*Which situations does it treat separately?*
There are two. The first is a stream that runs into `max_tokens` or the server timeout. The second is a stream that fails on a request that had itself sent a resumption token, the value used to pick a response back up.

*My stream hit `max_tokens`. Where do I look?*
With the beta enabled, the stream closes with a stop reason. Inspect the `message_delta` event: if it includes a resumption token, the stream can be resumed. The same applies when the server timeout is what ended the stream.

*Does the server timeout always end that way?*
It does not. In some cases the server timeout produces a `timeout_error` instead, so client code has to be ready for both outcomes.

*The request that carried my token failed midway. What now?*
Repeat that request, and include the identical token.

*Do I need a particular model or cloud just to stream?*
Streaming itself works with every Claude model. It is offered on the Claude API, Amazon Bedrock, Claude Platform on AWS, Microsoft Foundry, and Claude Models on Google Cloud in both the Anthropic managed and Google managed forms. Amazon Bedrock's `bedrock-runtime` endpoint supports streaming too, with the caveat that it does not stream plain server-sent events.